`write:claude_tag` is the scope that permits changing a Claude Tag Bundle's GitHub repository lists, and `read:claude_tag` is the scope that permits reading them. They belong on an Enterprise Admin API key, which you store in `ANTHROPIC_API_KEY`. This key requirement is in addition to the general prerequisites of the Claude Tag API, a beta that only Claude Enterprise organizations can use.